Building a help desk assistant on Claude raises five questions that one prompt can settle in sequence. Who is Claude? An IT support AI drawing on knowledge base data. What does it draw on? Entries wrapped in `<kb>` tags. When does it consult them? Always, and first. What does a reply look like? It follows a required response format. How is its understanding checked? It writes its own test questions and answers them from the entries. Arranged in that order, these parts make up Anthropic's example of a support prompt grounded with retrieval.